The backend of a food truck planning app assigns its own job number to every weather lookup. When returning a forecast to Claude, the developer put that job number in the reply as the reference.

The Claude Messages API expects a different value there. In a tool loop the IDs must match: the `tool_use_id` of the `tool_result` block, which carries the tool's output, repeats the `id` of the `tool_use` block, which is the call it answers. Claude's call looks like this:

```json
{
  "type": "tool_use",
  "id": "toolu_01T1x1fJ34qAmk2tNTrN7Up6",
  "name": "get_weather",
  "input": { "city": "San Francisco" }
}
```

The result, placed in a `user` message, uses the same string:

```json
{
  "type": "tool_result",
  "tool_use_id": "toolu_01T1x1fJ34qAmk2tNTrN7Up6",
  "content": "Morning fog, then sun. High of 64°F, wind 15 mph."
}
```

The app should read `id` from the call and copy it into `tool_use_id` in place of the job number.